A travel booking site has many services with SPIRE identities, but only the itinerary writer should reach the Claude API. The developer wonders whether an identity shaped like a URI can be matched at all.

A Workload Identity Federation rule decides which tokens are accepted. For SPIFFE, it matches two claims of the JWT-SVID, the workload's signed identity token: `sub`, which holds the SPIFFE ID, and `aud`, the audience the workload requests, for example through spiffe-helper.

```json
"match": {
  "subject_prefix": "spiffe://prod.example.com/ns/inference/sa/worker",
  "audience": "https://api.anthropic.com"
}
```

`subject_prefix` treats the SPIFFE ID as opaque text, so an exact value works, and so does a prefix match ending in `*`. The `audience` value must be the one the workload asked for. For patterns more complex than a prefix, use a Common Expression Language (CEL) `condition`.